After several new hires at a catering firm, finance director Amara can no longer say with confidence who is able to send a payment, who signs it off, and who could alter a supplier's account number.

Orla Finance Ai Recipes, a Claude marketplace plugin of finance recipes packaged as skills, includes orla-recipe-approval-matrix for this question. The skill checks who in a company can start, send and approve payments. It also checks who can change payees' bank details, book transactions and manage the team. Beyond those permissions, it walks the payment approval rules band by band for each proposer, so each band of the rules is examined for each person who puts a payment forward. Amara can run it on a file she attaches, or on live books if the Orla plugin is connected.